# Data controls for Claude on Google Cloud's Agent Platform

The Claude API keeps a Google Cloud project's encryption key and storage bucket settings for Claude on Google Cloud's Agent Platform in a `BetaGoogleManagedProjectDataControls` object. An organization has one of these objects for each Google Cloud project that it has proved it owns. The object can be read and updated, but it cannot be created or deleted.

Updates go through the beta endpoint Update Google-Managed Project Data Controls, `POST /v1/organizations/providers/google/projects/{project_number}/data_controls`, which returns the object. The endpoint switches a control on or off, or changes the key or bucket assigned to a region. Any control or region that the request does not mention keeps its current setting.

There are two controls, each an optional body parameter. `cmek` is the customer-managed encryption key control, and `storage` is the customer-owned storage control. A request carries `cmek`, `storage`, or both.

Keys and buckets are assigned per region, and a request's region follows from the Google endpoint that it is sent to:

| Region code | Google endpoints |
|---|---|
| `us` | The US multi-region endpoint and the regional endpoint of every location whose name starts with `us-` |
| `eu` | The EU multi-region endpoint and the regional endpoint of every location whose name starts with `europe-` |
| `sg` | The `asia-southeast1` regional endpoint |
| `global` | The global endpoint, wherever Google serves the request |

Anthropic may add regions.

Two conditions limit who can make changes. The organization must have proved ownership of the project, and only one organization at a time can have controls turned on for it. When another organization has them on, or turned them off recently, the update fails with HTTP 409 and `gcp_project_controlled_by_another_organization`. The message states how long to wait.